With a hackathon two days away, Noor has separate snippets for transcribing speech, asking Claude and speaking the reply. What she lacks is one program that listens, answers aloud and then listens again.

The Claude Cookbook provides that program as a Python script, `stream_voice_assistant_websocket.py`. It is a complete conversational voice assistant built on Claude and ElevenLabs, and the Cookbook describes it as production-ready. It records from the microphone until the user presses Enter, then transcribes the recording with ElevenLabs speech-to-text. Claude's reply is streamed, and the conversation history is kept across turns. WebSocket-based text-to-speech turns the reply into audio with minimal latency, and a custom audio queue provides gapless playback. A continuous conversation loop then starts the next turn.

Noor can use the script to see how her three snippets fit together in a real application.